A financial model has to respond when someone switches scenarios or changes an assumption. A pre-computed number typed into a cell that should be calculated does not respond, and it breaks every downstream integrity check without any visible sign. That reasoning is why the 3-statement-model skill in Anthropic's anthropics/financial-services repository has Claude write Excel formulas rather than hardcoded values when completing a template.